Fetch-at-eval-time is a pattern that `/claude-api build-eval` offers for production inputs that contain PII (personally identifiable information) or fall under a retention policy. The repo stores only the identifiers of the chosen inputs. When the eval of the Claude application executes, the runner, meaning the script that runs the app against each input, retrieves the real inputs by those identifiers. Nothing sensitive ever lands on disk. It is one of three options for such data; the others are an owner-anonymized sample and synthetic rewrites.